Seven competency facets, plus logic that branches by level and role, made one company's performance review spreadsheet clear to its HR team and to almost nobody else. Managers can now work through a guided, interactive version that puts the right questions to them, uses the rubric matching the role, and generates the review. The company is Jamf, and the tool is a skill it built in Claude Cowork, as reported in Anthropic's guide "Deploying Claude across your organization."